A legal operations manager keeps the company's subsidiaries in a messy spreadsheet and doubts it is good enough to share. He assumes he will have to recite each one from memory.

He can upload the spreadsheet as it is. The Entity Management module (Part 2E) of the cold-start-interview skill, in the corporate-legal plugin of Anthropic's claude-for-legal repository, begins by asking for an org chart or entity list, "even a rough one, even a spreadsheet". The skill's reason is that reading a file is faster and more accurate than answering from memory. The module takes 2–3 minutes if active.

From the upload it extracts entity names and types (Corp, LLC, Ltd, branch and so on), the jurisdiction of formation for each, the ownership chain and percentages, and any entities flagged as dormant or inactive. The result is written to `## Entity Management` in the plugin config.